**Q: So I've got hold of the AI Companion controller in my Android Zoom app. Now what can I ask it? Mostly I want to know if it's on and whether summaries are available.**

Three methods on `InMeetingAICompanionController` cover that, per the AI Companion reference in the partner-built Zoom plugin for Claude, in Anthropic's knowledge-work-plugins repository. In the Zoom Meeting SDK for Android, `isAICompanionEnabled()` tells you whether AI Companion is enabled for the meeting. `getAvailableFeatures()` returns a `List<AICompanionFeature>`. `isFeatureAvailable(...)` checks one specific feature, such as `SMART_SUMMARY`, the auto-generated meeting summary.

```java
boolean isEnabled = aiController.isAICompanionEnabled();

List<AICompanionFeature> features = aiController.getAvailableFeatures();
for (AICompanionFeature feature : features) {
    Log.d("AICompanion", "Feature available: " + feature.name());
}

boolean hasSummary = aiController.isFeatureAvailable(AICompanionFeature.SMART_SUMMARY);
```